**A teammate wants to paste the server address and auth token straight into the `tool_addition` block so the system message is self-contained. Will Claude's Messages API take that?**

That block is the wrong place for them. When you add an MCP connector server mid-conversation (beta), the `tool_addition` block refers to the server by name only, through `mcp_server_name`, and never carries a URL or a token. Both belong in the server's entry in the request's `mcp_servers` list.

The block's `definition` holds an `mcp_toolset` object, identical to the one you would otherwise place in the `tools` array. If your toolset uses `default_config` or `configs` there, it can use them here too. The feature requires the beta header `inline-tools-2026-09-15` and a single `mcp-client` header, either `mcp-client-2026-09-15` or `mcp-client-2026-11-21`.